**AI Across the Software Development Lifecycle: The Travelers Example**

The software development lifecycle is the sequence of stages through which software moves from an idea to a running system. Anthropic's customer case study on Travelers, titled "Deepening risk expertise through AI," names five such stages: discovery, design, build, test and deployment. According to the case study, Travelers is integrating AI throughout all five. This is presented as one part, among other things, of the company's AI work.

Two Anthropic offerings appear in the account. Claude is credited with supporting faster prototyping and smarter analysis across the Travelers enterprise. Claude Code is credited with advancing modern engineering practices, and the case study lists three areas: code generation and analysis, documentation, and testing.

The reported outcomes concern how code moves through engineering teams. Committing code means recording a set of changes, and merging means combining those changes with a shared codebase. Anthropic's case study says that teams at Travelers are writing more code, committing it more frequently, and merging it into Travelers' environment faster. Of these three outcomes, merge speed is the one attached to a headline figure: the case study reports that time to merge code fell by 50%. The increases in code written and in commit frequency are described in words, as directions of change.